A partnerships manager at a staffing software company notices that a supposedly simple confidentiality agreement also bars her company from hiring the other side's people or working with its rivals. She wants to know if a quick triage would catch that.

Such terms are restrictive covenants, and the nda-review skill in the commercial-legal plugin of Anthropic's claude-for-legal repository has a check for them. Claude is told to look for non-solicits covering employees or customers, non-competes, exclusivity, and any restriction on who else the receiving party can engage with. The verdict comes from the team's playbook, its recorded contract positions, in `~/.claude/plugins/config/claude-for-legal/commercial-legal/CLAUDE.md`. When the playbook is silent, the skill directs Claude to ask, and it gives the reason: restrictive covenants are jurisdiction-sensitive and the team's posture matters.